**Q: How do I register a deal with Zoom by API, and how do I find out which campaigns I can link it to?**

Use the Deal Registration tag of the Zoom Commerce API. The Commerce reference in the partner-built Zoom plugin from anthropics/knowledge-work-plugins gives `POST /commerce/deal_registration` (operation ID `createDealReg`) for creating a new deal registration for a partner. To see campaigns, call `GET /commerce/campaigns` (`getCampaigns`), which retrieves all valid Zoom Campaigns that a deal registration can be associated with. For a listing, `GET /commerce/deal_registrations` (`getAllDealRegs`) gets all valid deal registrations for a partner. Note that the create path is singular, `deal_registration`, while the list path is plural, `deal_registrations`.